Linked billing, in the Claude Platform OAuth beta, lets a customer's Claude organization pay for a product's Claude usage, and its flow begins inside the product. A user at the customer's company clicks the "Link your Claude organization" button. The browser sends that click to the product's back end, which redirects the browser to Claude's approval page on `auth.claude.com`. There the user signs in and approves the developer's OAuth app, provided they hold the Admin or Billing role in the customer's organization.